**Design note: how account skills sync to Claude Code**

**Purpose.** Skills give Claude specialized knowledge and workflows. The sync makes the skills enabled in your Claude settings load in Claude Code in the terminal. It covers skills you created or turned on, plus those an owner provisioned for your organization.

**Preconditions.** Claude Code must be v2.1.273 or later and signed in with the same Claude account. Skills don't sync under API key sign-in or when Claude Code runs on a cloud provider such as Amazon Bedrock.

**Direction.** The sync only reads from your Claude account and never changes anything in it. You manage the skills themselves in Customize > Skills, which lists Anthropic skills (created, tested, and maintained by Anthropic) and custom skills you uploaded, each with a brief description and when it was enabled or uploaded. The switch beside a skill turns it on or off, and a disabled skill isn't available to Claude.

**Timing.** Skills sync at the start of a session. Claude Code then checks for changes about every 10 minutes.

**Inspection.** To see synced skills, run this command and look under "claude.ai sync":

```
/skills
```

**Opting out.** Set `syncClaudeAiSkills` to `false` in your Claude Code settings.

**When a skill goes unused.** Confirm that it is toggled on in Customize > Skills. Check that its description field clearly says when it should be used and that its instructions are clear and well-structured. An explicit request can also help, for example "Use my brand guidelines skill to create a presentation."